The database behind a podcast-editing service has one column for each transcript handed to a Claude agent, and it holds the ID from the upload. While building the "remove transcript" button, the developer wonders whether that value is enough.

It is not. In Claude Managed Agents, attaching an uploaded file to a session (a running conversation with an agent) produces a session resource, which has an identifier of its own. The Anthropic Go SDK returns it from the beta call `client.Beta.Sessions.Resources.Add`, and it starts with `sesrsc_`, as in `sesrsc_01ABC...`:

```go
resource, err := client.Beta.Sessions.Resources.Add(ctx, session.ID, anthropic.BetaSessionResourceAddParams{
    BetaManagedAgentsFileResourceParams: anthropic.BetaManagedAgentsFileResourceParams{
        FileID: file.ID,
    },
})
if err != nil {
    panic(err)
}
fmt.Println(resource.ID) // "sesrsc_01ABC..."
```

The service needs a second column for `resource.ID`. When the editor removes the transcript, `client.Beta.Sessions.Resources.Delete` takes that `sesrsc_` value rather than `file.ID`.